A data engineer named Tomás approves shell command after shell command while Claude Code reshapes CSV files. He wants fewer interruptions, set once in a file.

The fit is auto-allow, a mode of Claude Code's Bash sandboxing in which Claude Code approves most sandboxed Bash commands for him. It requires two keys set to `true` in `~/.claude/settings.json`:

```json
{
  "sandbox": {
    "enabled": true,
    "autoAllowBashIfSandboxed": true
  }
}
```

There is a cost. With auto-allow, Bash commands can change or delete files with no prompt in folders that sandboxed commands can write to. A script written there can later run outside the sandbox, for example if Tomás runs it himself. Some commands can still prompt, such as those matching an ask rule. In Claude Code v2.1.345 and later, auto-allow doesn't approve commands in auto mode, which is a separate permission mode.